**How a `content_sha256` precondition is evaluated**

A `content_sha256` precondition makes a memory update in Claude Managed Agents conditional. The update applies only if the hash of the content currently in the memory store still matches the hash you read. Memory stores are a beta feature for keeping agent information across sessions. When the hashes differ, re-read the memory and retry the edit against the fresh state. In Python, the re-read is `client.beta.memory_stores.memories.retrieve()` and the retry is another `client.beta.memory_stores.memories.update()` call.